**A colleague told me the Gmail connector lets Claude send email, not just prepare drafts. Is she correct?**

She is. The Gmail connector in the Claude marketplace includes five tools for writing and sending mail. Two concern drafts, which are unsent messages: `create_draft` and `list_drafts`. The other three are `reply`, `forward` and `send_message`. The listing's tagline mentions only drafting on the writing side ("Draft replies, summarize threads, & search your inbox"), so the sending tools are easy to overlook, but `send_message` appears in the connector's tool list together with `reply` and `forward`.